An on-call developer at a retail company sees her marketplace-checking job log only "403" and stop. The handler she inherited discards the response body, so she cannot tell one kind of refusal from another.

The job calls Validate Plugin Marketplace Repository (`POST /v1/organizations/plugin_marketplaces/validate_repository`), a Plugins API endpoint for Claude Enterprise organizations. Like any method, it can return the general HTTP errors of the Claude API. It also has one error code of its own: `sandbox_egress_restricted`, which arrives with HTTP status 403. The code appears in the response body as the value of `error.details.error_code`.

She changes the handler to parse the JSON body on failure and log `error.details.error_code` next to the status. A 403 carrying `sandbox_egress_restricted` is now visible in the logs as that specific error.